A locksmith franchise drafts training quizzes with a shell script around the `ant` CLI. The script exports a workspace ID and uses no profile, and the export has no effect on the sign-in.

Without a profile, `ant` does not pass `ANTHROPIC_WORKSPACE_ID` into the Workload Identity Federation (WIF) exchange, which trades a JWT for a short-lived token. The fix is a federation profile, a named configuration file, that sets `workspace_id`. Here it is saved as `<config_dir>/configs/production.json`:

```json
{
  "version": "1.0",
  "authentication": {
    "type": "oidc_federation",
    "federation_rule_id": "fdrl_...",
    "identity_token": {
      "source": "file",
      "path": "/var/run/secrets/anthropic.com/token"
    }
  },
  "organization_id": "<UUID>",
  "workspace_id": "wrkspc_..."
}
```

```bash
export ANTHROPIC_PROFILE="production"
```

Once a profile is loaded, environment variables fill fields that it omits and never override fields that it sets explicitly. `ANTHROPIC_WORKSPACE_ID` would therefore supply `workspace_id` only if the profile left that field out.